**Can you walk me through the breakdown chain from start to finish? I want to know where my technicians come in.**

The breakdown-to-next-report skill in the Claude for Manufacturing plugin lays out five steps. Step 1 is the trigger: a machine goes down. In step 2 the evidence is read together, and in step 3 the likely causes are ranked. Your technicians come in at step 4, when a technician works through the ranked list at the machine. Step 5 closes the loop: the diagnosis and the resulting downtime feed into the downtime log and exceptions of the next production report, through the `daily-production-report` skill.